Some managed Kubernetes distributions hand out Service addresses from a range beyond `10.0.0.0/8`, `172.16.0.0/12` and `192.168.0.0/16`. The proxy of an MCP tunnel on Claude Platform, a research preview feature, dials only those three RFC1918 ranges by default. On such a cluster, find the Service CIDR and put it in the proxy's `upstream.allowed_ips`, together with any private ranges still needed, since the setting replaces the default. To learn whether your cluster is affected, compare the output of this command with the private ranges:

```bash
kubectl get svc kubernetes -n default -o jsonpath='{.spec.clusterIP}'
```